**A moved figure has no code behind it**

A reviewer asks Dr. Okafor to relabel the axes on a chart, but Claude can't find the code that drew it. She had brought the chart over from the old Claude Science desktop app in early December 2026.

Work added to Claude from the Claude Science desktop app on or before December 16, 2026 may be missing the scripts for some figures. The scripts can still be added, unless the project has since been shared, upgraded, or archived. Her project has had none of those changes, so she does the following:

1. Quit the Claude Science app.
2. Reload claude.ai/move-claude-science and add the work again.
3. Start a new chat in the project.
4. Ask Claude to use the figure's saved script in "How this was made - more.txt".